The developer of a game-dialogue tool wants his eval report to show spend in dollars and response time in seconds. One of the variants he tests runs under a custom model name, and he has been tracking its rates in a side spreadsheet.

Both needs have a home in `_state.json`, the state and report configuration file of the `/claude-api hillclimb` workflow for improving Claude-powered apps against a fixed eval. `perf_fields` declares performance fields, each shown here with an `id`, `label` and `unit`, overriding what the report infers from the data. `prices` maps a model name to its input (`in`) and output (`out`) rates.

```json
{ "perf_fields": [
    {"id": "cost_usd",  "label": "Cost",    "unit": "$"},
    {"id": "latency_s", "label": "Latency", "unit": "s"}
  ],
  "prices": { "my-custom-model": {"in": 2.0, "out": 8.0} } }
```

He replaces `my-custom-model` and the example rates with his own model name and figures. Both keys are optional.